**Spinner, silence, then the whole summary: did my Opus 5.6 request go wrong?**

*Q: With `claude-opus-5-6` and `display: "summarized"`, my chat panel sits empty for a while before any reasoning text appears. Did I set a parameter incorrectly?*

No, that timing is how Claude Opus 5.6 works, and Claude Sonnet 5.6 (`claude-sonnet-5-6`) behaves the same way. On these two models the streamed thinking summary, which is a condensed account of Claude's reasoning, is delivered once the reasoning has ended rather than during it. Your code therefore prints the summary after a pause. If you want the panel to show status while the model is still reasoning, use thinking titles, which fill that pause.